**`--repository '[]'` and `--read-only-repository '[]'`**

These CLI arguments clear a Claude Tag Bundle's repository lists through Update Bundle Repositories in the Claude Tag API (beta, Claude Enterprise organizations only). The first empties the write access list, and the second empties the read-only list:

```
--repository '[]'
--read-only-repository '[]'
```

Other clients clear either list by sending their own empty list. That value is `[]` in general, `[]string{}` in Go, and `List.of()` in Java.